**A task whose server is missing from the session**

If a Claude Code session lacks the Model Context Protocol server that holds one of its MCP tasks (long-running server-side jobs), the job may be continuing out of reach. Put the server back using the identical name and resume the session once more. The exception is a claude.ai connector that hasn't finished loading, where waiting is enough. Claude Code reports this case with the message `server '<name>' is not configured in this session; the task may still be running on it`.